**`tool_name` on `tool_result`: conditioning on tool identity**

`tool_name` on an Inference hooks `tool_result` block names the tool behind the output, letting a policy condition on tool identity without cross-referencing the earlier `tool_use` block. It can be `null` when unknown. Next to it, `content` is the output as text, with parts joined by newlines, and `is_error` tells whether the call failed. Only Claude Enterprise organizations can use Inference hooks.